**Exploring a project before adding a README**

To document a code base, Claude may need to learn which files exist and then read some of them. Both needs are met by one command of the text editor tool in the Claude Messages API (`str_replace_based_edit_tool`). Pointing it at `src/` requests a listing of that directory's contents. Pointing it at `primes.py` requests the file's text, all of it or only a span of lines. That reading command is `view`, and the application carries out the read or the listing.